After a conference ends, an events company cleans up dozens of temporary Slack channels. An admin tries to drop one from Claude's setup in claude.ai and is refused, then deletes it in Slack and it disappears from Claude's setup anyway. The developer maintaining the channel inventory wants to understand the difference.

Claude Tag read-only mode, part of the beta Claude Tag API for Claude Enterprise organizations only, handles manual channel changes this way while on:

| Change | Result |
| --- | --- |
| Setting up a channel in claude.ai's administrative settings | Refused |
| Removing a channel from Claude Tag | Refused, unless the channel has a setting that stops the API from removing it |
| Deleting the channel in Slack | Allowed |

Deleting a channel in Slack also removes it from Claude Tag, so the inventory should expect channels to vanish that way even with the mode on.